During exam week, a tutoring platform's script calls the Claude Tag API to turn Claude off in the #proctors Slack channel. An hour later Claude is answering there again: a staff member turned it back on in claude.ai.

This is expected while Claude Tag read-only mode is off. The staff member's change holds until the pipeline (the scripts or Terraform configuration calling the API) writes that value again.

Read-only mode, an organization setting that limits manual changes in claude.ai and Slack, changes the outcome. With it on, claude.ai refuses the staff member's attempt to turn Claude on, so the channel stays as the script left it. An organization owner enables the mode in claude.ai as **API / Terraform read-only mode**. The Claude Tag API is in beta and offered only to Claude Enterprise organizations.